Rewording instructions has eaten a developer's afternoon: the Claude Sonnet 5.5 agent that maintains her knitting-pattern generator rarely turns to the stronger model she connected. She hopes that the suggested system prompt for coding tasks, from the advisor tool's documentation, will change that. The advisor tool lets a working model consult a second one.

Anthropic tried that prompt on September 24, 2026, with a Claude Opus 5.5 advisor, in four configurations: `high` and `xhigh` effort, each with the prompt and without it. Every configuration made one attempt on each of 20 SWE-bench Pro problems. At `high`, the default effort of Claude Sonnet 5.5, consults stayed at zero either way. At `xhigh`, the count went from 3 without the prompt to 4 with it.

Consults appeared only at the higher effort, so she should vary effort alongside the prompt and count consults on her own tasks.